A Cloud Storage client that starts a resumable upload with a Google Cloud service account key from a Claude Code session behind the self-hosted Agent Proxy gets refused, and it must be configured to send the upload as a single request. More broadly, the proxy attaches the key's access token to only some Cloud Storage JSON API calls and BigQuery calls. A call outside that set can return 403 with a body that begins `request refused by the agent proxy, not by Google:`, followed by the reason and the suggested action.